**I'm new to admin work and I see three different things with "Cowork" in the name when I build a role. How are they different?**

Custom roles on Claude Enterprise plans split Cowork access into three capabilities:

- **Cowork** gives access to Claude Cowork itself.
- **Cowork in the cloud** lets members run Cowork tasks on Anthropic's infrastructure instead of their own computer, so the tasks can keep running across desktop, web, and mobile.
- **Chat and Cowork unified** lets members use the new unified Claude experience, which combines chat and Cowork.

If your organization has a deprecation date for the separate chat and Cowork experience, these three stop being separate role capabilities after it. The date is in the email sent to your organization's admins.